Dana administers a publisher's network, which already filters some websites through a proxy and DNS rules. The editors want Claude to open web pages from Claude Desktop on third-party (3P). She has started drafting a second copy of her blocklist, assuming that Claude fetches pages from somewhere outside her network.

That assumption doesn't hold for the built-in browser, the **Browser** pane in tasks and Code sessions. Its pages load directly from the user's device, so the network's proxy, firewall, and DNS filtering apply to them. Her existing rules cover the pane's page loads on that network, and when an editor reports that a page won't load there, those rules are worth checking.

Dana does have one firewall change to make: she allows `releases.claude.com` for the site safety check. Without a completed check, users can browse a site, but Claude can't read or act on it.